**Before asking Claude Code for ZDR check code, confirm your setup**

Make sure telemetry is on and that Claude Code isn't running via a cloud platform or a Claude apps gateway, since any of those stops this from working. Never paste in your customers' names or Anthropic's eligibility list. With that settled, run `claude update`, open the repository where your requests are built, and have Claude Code write Claude Platform's end-customer zero data retention (ZDR) eligibility check using this prompt:

```text
/claude-api customer-zdr-eligibility
```